Chat, Projects in chat, web search, Research, and a limited Claude Code terminal continue after a chat-only Claude Enterprise organization changes its HIPAA setup. No setting restores Cowork in the cloud, Dispatch, Claude Code Review, Claude Security, Claude Tag, Channels, self-hosted environments, MCP tunnels (existing ones included), the built-in browser, "Skip all approvals" mode, or export of Cowork and local sessions. The same holds for Claude Code usage and GitHub analytics, and for web fetch, the plugin directory, team memory, and memory sync in Claude Code. The change responsible is the unified HIPAA configuration.